`BetaManagedAgentsDeletedMemory` is the confirmation object that the Claude API's beta Delete a Memory endpoint returns with HTTP 200. It has three fields. `type` is `"memory_deleted"`, `memory_id` is the `mem_...` ID of the memory that was deleted, and `id` is a deprecated field holding that ID too. An example response with placeholder values:

```json
{
  "id": "id",
  "memory_id": "memory_id",
  "type": "memory_deleted"
}
```